**Q: What's the overall plan for moving a live Claude Enterprise MCP tunnel to a different certificate option? I assumed I'd edit the config and redeploy.**

The change works by replacement rather than by editing the running install. You set up a second install that uses the new certificate option, confirm that it passes the setup page's tool call test, and then remove the first install. Only one special case involving the tunnel's certificate authorities (CAs) removes the first install earlier. One prerequisite comes before everything else: if a CA replacement is in progress on the tunnel, finish it before you start. During the overlap, both installs count toward the tunnel limits, so plan your tunnel client count before you add the second one.